**What comes back when the response isn't JSON?**

Creating a message with the Anthropic Java SDK yields a typed object such as `Message`. File content is different: the Claude API may send data that isn't necessarily parsed as JSON, and the SDK defines separate methods that hand such data over as a binary response. Downloading a file is one of them. The type to declare for the result is `HttpResponse`, imported from `com.anthropic.core.http`.

```java
import com.anthropic.core.http.HttpResponse;

String fileId = "file_abc123";
HttpResponse download = client.files().download(fileId);
```